`bar-prep-questions`, a skill in the law-student plugin of Anthropic's claude-for-legal repository, begins by telling Claude to load the student's practice profile. That file supplies four things: the bar jurisdiction, the exam format, the weak subjects and the prep course. A study plan in the same folder is loaded too, but only if it exists; it shows which subject is scheduled for today and which subtopics remain weak. The two paths are:

```
~/.claude/plugins/config/claude-for-legal/law-student/CLAUDE.md
~/.claude/plugins/config/claude-for-legal/law-student/study-plan.yaml
```